When pauses between bursts of traffic leave a user waiting on the next Claude API request, pre-warming the prompt cache is not the only answer. The cache can be given a longer duration, known as its TTL, or the application can use keep-alives. Either one addresses the same post-pause request that pre-warming targets. Each of the three options adds to the bill, so the charge is recorded next to the time saved when choosing among them.